Before a monthly meeting, a payroll administrator for a restaurant group moves back and forth between windows: one for workforce information, one for process instructions, one for his notes. He wants less hopping and a quick summary of the trends.

According to its listing in the Claude marketplace, the Paycor WISE Assistant plugin saves time by reducing context switching, which is the moving between applications that he is tired of. The stated reason is that workforce information and Paycor process guidance are both accessible directly in Claude.

The listing also claims faster answers and insights. Users ask questions in plain language, retrieve authorized information, and summarize workforce trends or reporting insights. For the meeting, he could ask in Claude for a summary of workforce trends. The information he retrieves is the information he is authorized to see, since responses reflect his Paycor account, role and permissions.